**Group member results from the Compliance API have emails. How do I get names?**

Look them up in the organization users list. A record from `GET /v1/compliance/groups/{group_id}/members` includes `user_id`, `email`, `created_at` and `updated_at`:

```json
{
  "user_id": "user_01WxYzAbCdEfGhJkMnPqRsTu",
  "email": "priya@example.com",
  "created_at": "2025-06-01T10:00:00Z",
  "updated_at": "2025-06-15T14:30:00Z"
}
```

For the full name, call `GET /v1/compliance/organizations/{org_uuid}/users`, find the record whose `id` equals the member's `user_id`, and read its `full_name` field. Both endpoints require a Compliance Access Key with `read:compliance_user_data`, so one key with that scope handles the member list and the name lookup.